**Q: How does the enterprise-devops Kubernetes skill actually talk to a cluster?**

It works with the sample plugin's kubernetes MCP server. In the plugin-dev plugin's advanced plugin example (`anthropics/claude-plugins-official`), the Kubernetes Operations skill of `enterprise-devops` shows three calls to that server, which list pods, fetch a pod's logs and apply a manifest:

```javascript
const pods = await tools.k8s_list_pods({ namespace: 'default' })
const logs = await tools.k8s_get_logs({ pod: 'api-xyz', container: 'app' })
const result = await tools.k8s_apply_manifest({ file: 'deployment.yaml' })
```

`k8s_list_pods` takes a `namespace`, `k8s_get_logs` takes a `pod` and a `container`, and `k8s_apply_manifest` takes a `file`.